**I'm writing typed wrappers around Claude's organization endpoints. What type does the call that creates an RBAC Group give back, and is it a beta endpoint?**

The call returns a `BetaRBACGroup` object, and yes, it is beta: Create RBAC Group (`POST /v1/organizations/rbac_groups`) sits under the beta organization part of the Claude API reference. Don't confuse the object's type name with the `type` field inside the JSON. In the example success response, that field reads `"rbac_group"`, while `BetaRBACGroup` is the name of the returned object. Your wrapper will be usable only by Claude Enterprise organizations, since the RBAC Groups API is restricted to them.